**`has_more` is gone from my Skills list response, and a saved cursor stopped working. All I did was remove a beta header. What gives?**

The Claude Skills API has two list shapes. With `skills-2025-10-02`, a list returns `{ data, has_more, next_page }` and versions come oldest first. Without that header, a list returns `{ data, next_page }`, with no `has_more` field. It accepts a `limit` from 1 to 1,000, defaulting to 20, and versions come newest first. Page cursors do not carry over: one issued under either shape is invalid on the other, so discard the saved cursor and start paging again. Also revisit any logic that assumed oldest-first ordering of versions.